**PHP dev here. I'd like to call `new Anthropic\Aws\Client()` with empty parentheses. Which variables does the container need?**

Set two. `AWS_REGION` holds the AWS region, and `ANTHROPIC_AWS_WORKSPACE_ID` holds the ID of the Claude workspace that Claude Platform on AWS routes your requests to. With both in the environment, the no-argument form works. Constructor arguments are the alternative:

```php
// Both values from the environment
$client = new Anthropic\Aws\Client();

// Both values as arguments
$client = new Anthropic\Aws\Client(awsRegion: '...', workspaceId: '...');
```

Each value is mandatory and neither has a default fallback. If the container lacks one and no argument supplies it, the client throws during construction and no request is sent. AWS credentials are resolved separately, through the standard AWS precedence chain.